**My notes say the self-hosted Claude Managed Agents server propagates just `traceparent` when tracing is on. Still accurate for 0.20.0? I maintain the header allowlist on our MCP server.**

Your notes need an update for 0.20.0. When you export traces, a 0.20.0 server forwards the caller's `tracestate` header along with `traceparent`. This is one of the behaviors that differ from 0.18.0.

Since your MCP server works from an allowlist, add `tracestate` to it if unknown headers get rejected. The same applies to any model gateway between your server and the inference provider: if it refuses headers that it doesn't recognize, allow `tracestate` there as well. The forwarding is tied to trace export, so this step concerns deployments that export traces.